**Where the complexity in AI evaluation lies**

Better prompts, sophisticated grading and performance optimizations account for the complexity of an AI evaluation system. The structure underneath them is small: feed a dataset of sample inputs to Claude and gather the results in a structured form. Someone who has built that much has already built most of what such a system does. Claude Academy's course "Building with the Claude API" calls this structure the core evaluation pipeline and describes it as the basis of most AI evaluation systems.